**Q: How do I get one participant's raw video out of a Zoom meeting in a Windows C++ app?**

Three steps make up the flow in the zoom-meeting-sdk-windows skill, which belongs to the partner-built Zoom plugin and covers the Zoom Meeting SDK for Windows. First, start raw recording once `CanStartRawRecording()` returns `SDKERR_SUCCESS`. Second, call `createRenderer`, which fills an `IZoomSDKRenderer*` and takes a renderer delegate, the object that receives frames. Third, set the resolution and subscribe with the participant's `uint32_t` user ID.

```cpp
IZoomSDKRenderer* videoHelper = nullptr;
ZoomSDKRendererDelegate* videoSource = new ZoomSDKRendererDelegate();

// Step 2, after raw recording has started
SDKError err = createRenderer(&videoHelper, videoSource);
if (err != SDKERR_SUCCESS || !videoHelper) return false;

// Step 3
videoHelper->setRawDataResolution(ZoomSDKResolution_720P);
err = videoHelper->subscribe(userId, RAW_DATA_TYPE_VIDEO);
if (err != SDKERR_SUCCESS) return false;
```

Each step includes a check for `SDKERR_SUCCESS`. `ZoomSDKRendererDelegate` is the example's class derived from `IZoomSDKRendererDelegate`.